Split metadata carries a side effect for local clients. The method, used for OAuth through an MCP tunnel in Claude Enterprise, edits the authorization server's metadata and the MCP server's `/.well-known/oauth-protected-resource` document. Every reader of those two documents then receives tunnel hostnames, which accept connections only from Claude. Clients on your own network, Claude Code on a member's computer among them, can no longer sign in. If you run clients like that, choose **Tunnel OAuth configuration**, a connector setting that holds the URLs and leaves both documents unedited.